**What exactly is Claude Design? Is it a separate app I need to open?**

You don't need a separate app. Claude Design is the part of Claude that produces designs, interactive prototypes, one-pagers and other visual work from a chat with Claude. It is one of the templates that an artifact (a piece of work Claude builds alongside your conversation) can start from. Because of that, you can use it in any chat, in Claude Code and from the Artifacts tab. It comes with on-canvas editing, so you can adjust the result directly, and your design system is included.